**I want a chart of which commands my team runs in Claude Code. I see `compact` and `reset`, but all our own commands just say `custom`. Why?**

The `command_name` attribute on `claude_code.user_prompt` is set when a prompt invokes a command, and it treats names differently by kind. Built-in and bundled commands such as `compact` or `debug` are emitted as-is. An alias such as `reset` is recorded as the user typed it, not under its canonical name, so your chart may need to merge aliases itself.

Custom, plugin, and MCP command names collapse to `custom` or `mcp` by default. To get their real names in the OpenTelemetry export, enable tool details:

```bash
export OTEL_LOG_TOOL_DETAILS=1
```